**Two status codes among the Claude API's External Storage errors**

External Storage is a beta feature of the Claude API, served under `/v1/organizations/external_storage`, that lets an organization register a bucket in its own cloud account. Its errors carry an `error_code` string and a typed `details` object. Four of the codes divide evenly between HTTP 400 and HTTP 409.

| `error_code` | HTTP status | Details type |
|---|---|---|
| `storage_verification_failed` | 400 | `BetaStorageVerificationFailedErrorDetails` |
| `unsupported_region` | 400 | `BetaUnsupportedRegionErrorDetails` |
| `storage_already_registered` | 409 | `BetaStorageAlreadyRegisteredErrorDetails` |
| `storage_changed_concurrently` | 409 | `BetaStorageChangedConcurrentlyErrorDetails` |

On the 400 side, `storage_verification_failed` reports that the External Storage did not pass verification. Nothing was changed by the request, and the `failed_checks` array in the details lists what has to be fixed. The other 400 code, `unsupported_region`, concerns a single value: the region given in `provider_config.region` is not one where External Storage is available.

On the 409 side, `storage_already_registered` means that the organization already has External Storage for the same bucket and has not deleted it. The existing entry can be found by listing the organization's External Storage:

```
GET /v1/organizations/external_storage
```

That call returns the entries newest first. The remaining 409 code, `storage_changed_concurrently`, involves a second request that touched the same storage setting.

Because each status covers more than one code, the status alone does not identify the problem. A 409 can be either a duplicate bucket or a concurrent change, and the `error_code` tells them apart.